Two assumptions rated very unlikely to hold (5 on a 1-to-5 risk scale) that cannot be tested for 24 months or more amount to a red flag for a research project. One worked case has waits of 24 and 30 months: 24 to learn whether new cell types can be validated experimentally, and 30 to learn whether a knockout yields a biologically relevant phenotype. The case is a single-cell RNA-seq (scRNA-seq) study of enteroendocrine cells, the first practical example in Risk Assessment and Assumption Analysis, Skill 2 of the scientific-problem-selection skill in Anthropic's bio-research plugin.